`ttl: "1h"` extends a Claude API prompt cache entry's time-to-live to one hour, replacing the 5-minute default. It is written next to `type: "ephemeral"` inside the `cache_control` object on a content block. This TypeScript request applies it to a system prompt block:

```typescript
const response = await client.messages.create({
  model: "claude-opus-5-6",
  max_tokens: 16000,
  system: [
    {
      type: "text",
      text: "You are an expert on this large document...",
      cache_control: { type: "ephemeral", ttl: "1h" }, // 1 hour TTL
    },
  ],
  messages: [{ role: "user", content: "Summarize the key points" }],
});
```